Fatima finished setting up automatic fixes for her library's bots on Tuesday, yet the backlog of eight red pull requests from last week sits untouched. So does a brand-new one opened by `github-actions[bot]`.

Both cases are expected behavior for PR Steward, the Claude feature that pushes fixes to pull requests. It doesn't start by itself on a listed bot's pull request that was already open when PR Steward was turned on for that bot. It can start after the bot's next push, and Fatima can get it going sooner by commenting `@claude steward` from her account with write access.

The new pull request has a different cause. PR Steward doesn't start by itself on pull requests from `github-actions[bot]`, even when that bot is listed, so she comments `@claude steward` on those too.